**Q: I was about to look up groups by their names in the Anthropic Terraform provider's group listing, but a colleague says names aren't guaranteed to be unique. Is she right?**

Your colleague is correct. In the `anthropic_rbac_groups` data source of the Anthropic Terraform provider (`anthropics/anthropic`, in public beta), every entry in `items` has a `name` attribute, a String holding the name of the RBAC (role-based access control) Group. That name is not uniqueness-enforced, so a lookup by `name` could match more than one group.

Each entry also has an `id` attribute, a String holding the ID of the RBAC Group. When your configuration has to refer to one particular group, `id` is the attribute to use. Both attributes are read-only in this data source.